Years of small patches have left a car-rental booking assistant with helpers that tidy, trim and relabel past turns. Nobody can say which ones disturb Claude's earlier reasoning, and the budget owner wants no surprise charges from finding out.

Preserved thinking on the Claude Messages API keeps a `thinking` block valid only while the `system` prompt, `tools` and messages before it stay unchanged. The `claude-api` skill, bundled with Claude Code, hunts down such edits when invoked in the repository that builds the requests:

```text
/claude-api preserved-thinking-migration
```

It works through five steps in order: Scope, Find, Measure, Fix and Report.

The investigation does cost money. The test requests and the replays of captured sessions are real Messages API requests, billed at the model's normal rates. Before sending them, the skill states the cost and asks for approval, so the budget owner can see it first.